# Troubleshooting: the browser reached a host that `url_policy` should block

**Applies to:** `browser_toolset_20260801`, the browser toolset in the Anthropic Python SDK.

**Symptom.** A tab ends up on, or loads content from, a host outside your allowlist.

**Check 1: was a policy passed?** With `url_policy` unset, `navigate` is not checked.

**Check 2: how did the request start?** The policy, a `(context, url) -> None` function, sees only the address the model asks for in `navigate`. It never sees a redirect, a subresource or a navigation that a page starts. The fix is to intercept requests in the driver. The toolset does not expose the policy, so keep your own reference:

```py
def __init__(self, backend, **options):
    super().__init__(**options)
    self.backend = backend
    self._policy = options.get("url_policy")

def _on_request(self, request):  # registered with your backend, whose request object this is
    try:
        self._policy(BetaURLContext(), request.url)
    except Exception:
        request.abort()
```

Abort on any exception, and report a page-started navigation that you refuse as a `BetaNavigationRefused()` state change.

**Check 3: is the policy async?** An async policy refuses nothing unless the handler awaits it.

**Check 4: does the container have egress rules?** Interception does not see every request, so the browser's container should allow only the hosts the task needs. Also make sure that only the model loop's host can reach the DevTools port, since an open port gives unauthenticated full control and bypasses the policies and `confirm`.

**Related symptom: an approved call ran on a different page.** In the `confirm` callback, `context.tab_url` comes from the driver's last report. The page may have moved since, and the approved call runs wherever the tab is by then. A value of `None`, seen on the first call or for a tab the report does not list, means the page is unknown, not empty.